**We're on Microsoft Foundry and everything we deploy is Hosted on Azure. Can we pick either Opus 5.6 or Sonnet 5.6?**

Only Claude Sonnet 5.6 fits that setup. Microsoft Foundry has two hosting options for Claude, Hosted on Anthropic and Hosted on Azure. Claude Sonnet 5.6 is offered with both, while Claude Opus 5.6 comes as Hosted on Anthropic only. Running Claude Opus 5.6 on Foundry therefore means choosing the Hosted on Anthropic option.

The hosting choice can also affect server-side tools. With Hosted on Azure, web search is limited to the basic `web_search_20250305` and web fetch to the basic `web_fetch_20250910`.